# Troubleshooting: authentication errors in the Anthropic Ruby SDK after `ant auth login`

**Symptom.** A Ruby application calls the Claude API through the Anthropic Ruby SDK (the `anthropic` gem). The developer signed in with the `ant auth login` command. Requests succeeded for a while, and now they fail with an authentication error.

**Likely cause.** Signing in with `ant auth login` stores an access token, and that token expires. The Ruby SDK does not renew it, so requests made after expiry are rejected.

**Fix.** Run this command:

```bash
ant auth print-credentials --access-token > /dev/null
```

When the stored token has already expired, or is within 2 minutes of expiring, the command obtains a new token and saves it. Sending the output to `/dev/null` prevents the token from appearing in the terminal or in logs.

**Is a restart needed?** No. The SDK picks up the saved token on the next request that it sends, so the application can keep running.

**If renewal fails.** The command may print a warning that it couldn't renew the token. In that case, sign in once more:

```bash
ant auth login
```

**A separate check for API keys.** Applications that authenticate with an API key have a different condition to verify. If the key is a personal or service account key scoped to the organization, requests need the `anthropic-workspace-id` header, set to the ID of the workspace.